**Editing a prompt with Claude Code's default keys**

A line break that does not send the message is Ctrl+J in Claude Code, the action `chat:newline`; Enter sends it through `chat:submit`. Escape cancels the current input (`chat:cancel`), and Ctrl+_ or Ctrl+Shift+- reverses the last action (`chat:undo`). Ctrl+S stashes the prompt using `chat:stash`. For an external editor, press Ctrl+G or Ctrl+X Ctrl+E, both bound to `chat:externalEditor`, whose single-keystroke bindings also work in the agent view dispatch input. These actions all live in the `Chat` context, the main chat input area.